On a trail, a birdwatcher asks an identification app about a call, walks for twenty minutes, then asks again. The app caches its long shared prompt on the Claude API, but `response.usage` logs suggest the later question seldom reads from the cache.

Where gaps between calls sharing a cached prefix run past five minutes, prompt caching offers two options: the 1-hour TTL (the cache's time to live) or a keep-alive. Twenty-minute pauses are within the 1-hour TTL's reach. Calls that are hours apart, such as a dawn question followed by one at dusk, are not.

Two cases need no action. A cache that already reads well should be left alone. And if the app's overnight Batch API job shows misses among concurrent requests, those misses do not indicate a cache breaker, meaning something in the prompt that defeats caching.